**Request validation for `browser_toolset_20260801`**

Validation of the browser use toolset happens on the Claude API before Claude runs. It checks the `browser_toolset_20260801` entry in `tools`, plus every member `tool_use` block (a call to one of the toolset's tools) and every member `tool_result` block in the conversation. A malformed entry or block produces an `invalid_request_error`. The same error is returned when the request's `model` doesn't support the toolset. Supported models include `claude-opus-5-6`, `claude-sonnet-5-6`, `claude-haiku-5-5`, and `claude-opus-4-8`.